One port on a translation agency's glossary server answers four things: tool calls, OAuth discovery and token requests, a health check, and a small demo tool server with no login. The developer is about to make that port reachable for Claude.

In a Claude Enterprise MCP tunnel, a route exposes each path on its internal host and port, so all four would be reachable. Require authentication on each path, and place any endpoint that must work without it by kind:

| Endpoint | Placement |
| --- | --- |
| Glossary MCP tools | Route's port, authentication required |
| OAuth metadata, token, or registration | Can stay open on the route's port |
| Health check or metrics | A port that has no route |
| Demo MCP server with no sign-in | A port that has no route |

The health check and the demo server move to an unrouted port before the route is added.